A holding company has a parent Claude Enterprise organization with a linked organization for each subsidiary. Its central administrator wants to see who a Plugin is shared with inside one subsidiary, without collecting a separate key from each.

List Plugin Shares (`GET /v1/organizations/plugins/{plugin_id}/shares`) supports this through the `organization_id` query parameter. It works for a key with the `read:org_audit` or `read:compliance_org_data` scope that was created for all of the parent's linked organizations. The parameter names a child organization to read instead of the one the key was created in, given as a UUID or an `org_`-prefixed ID.

Two errors are worth handling. A value in neither format returns 400. An organization that is not a child of the key's parent, or where the Plugins API is not available, returns 404. The `read:compliance_org_data` scope is accepted only while the Compliance API is enabled.